**How do I get Batches items to fail on edited history?**

*I submitted known-bad Claude conversations through the Message Batches API as a canary, expecting `errored` results from the thinking-block check. None failed that way. Is the check off for batches?*

The default is just more lenient there. The history-editing check flags thinking blocks whose system prompt, tool list or earlier messages changed since they were produced. With `prefix_mismatch_behavior` unset, the Message Batches API drops the failing blocks rather than failing the item, and on some models it can let them through.

An item comes back `errored` for this check only if you set `prefix_mismatch_behavior: "error"`. The field lives at `thinking.block_binding.prefix_mismatch_behavior` and needs the beta `thinking-binding-controls-2026-08-01`. Until you set it, a successful batch item doesn't prove that the history was unedited.